A line that a translation agent added to `glossary.md` is missing a minute later, although its `edit` call reported success. Another translator's session had updated the same glossary shortly before. The agency runs Claude Managed Agents (beta) in self-hosted sandboxes, and the glossary lives in a memory store: Anthropic holds the authoritative copy, and each `EnvironmentWorker` syncs a local one at intervals (15 s by default).

This is how conflicts resolve. When the agent changes a file that also changed remotely since the last sync, the store wins. At the next sync the worker keeps the store's version, overwrites the local file and logs a warning. The `write` or `edit` call still succeeds, and the agent receives no error, so the developer should look for evidence in the worker's log. The agent can recover the lost line by re-reading the file and applying its change again.